A data engineer at a consulting firm feeds Zoom's published API description to a code generator and gets errors. What does come out seems to confuse numbers with text in some value lists and lacks newer calls he expected.

The OpenAPI reference in the partner-built Zoom plugin for Claude (anthropics/knowledge-work-plugins) warns that Zoom's OpenAPI specs have known issues that may cause errors during code generation, and it pairs four of them with workarounds. For enum type mismatches, he manually fixes the integer/string enum definitions. For missing required fields, he adds the required fields to the generated models. For invalid syntax, he validates and fixes the JSON before running generation. For outdated endpoints, he supplements the generated client with manual API calls for new endpoints. The v2 spec is deprecated and was last updated in November 2018.